**Decision guide: which options to pass when creating a Claude Managed Agents session**

A session in Claude Managed Agents (beta) is an agent instance within an environment. Besides the required agent and environment IDs, the create request accepts options that each answer a different need.

**Does spending need a ceiling?** Pass `budget`. The platform totals what the session consumes at public list rates and stops issuing new model requests when the total reaches `max_list_cost`. Make this choice up front: a budget attaches only at creation, although one that exists can later be adjusted or taken off.

**Should the agent stay active during tool calls?** Turn on async tools by setting `async_tools` to `{"type": "enabled"}` in the create request. The agent can then continue working and reply to messages while its tool calls are still running. This option affects client code too, because it changes how the client answers tool calls, so learn the async tools behavior before enabling it.

**Do the agent's MCP tools require authentication?** Pass `vault_ids`, which references a vault, a store of OAuth credentials. Token refresh is managed by Anthropic, so the application does not handle it.

| Need | Field at creation |
|---|---|
| Cap list cost | `budget` |
| Keep working during tool calls | `async_tools` |
| Authenticate MCP tools | `vault_ids` |

If the agent uses no authenticated MCP tools, there is no reason here to pass `vault_ids`.